An on-call engineer at a parking garage assistant gets a quick question from her manager: has anyone at Anthropic looked at our Claude API content lately? She wants an answer from the terminal, without building anything.

If Access Transparency is enabled and the Compliance API is on, such views appear as `anthropic_access` activities in the Compliance API Activity Feed. One curl request lists them, with the Compliance Access Key in `x-api-key`:

```bash
curl --fail-with-body -sS -G \
  "https://api.anthropic.com/v1/compliance/activities" \
  --data-urlencode "activity_types[]=anthropic_access" \
  --data-urlencode "limit=50" \
  -H "x-api-key: $ANTHROPIC_COMPLIANCE_ACCESS_KEY" \
  -H "anthropic-version: 2026-10-21"
```

To narrow "lately" to a period, she adds the date filters `created_at.gte` and `created_at.lt`. The response envelope has `has_more`, `first_id` and `last_id`, and pagination behaves as it does for every other Activity Feed query.